# Design note: which Amplitude account Claude Tag should sign in as

**Context.** Claude Tag's Amplitude connector has a route called **Sign in to Amplitude as Claude**. An admin signs in to Amplitude as some user, and Claude then works through Amplitude's MCP tools as that user. The open question is whose account to use.

**Decision.** Create an Amplitude user solely for this connector, with an address such as `claude@yourcompany.example.com`, and sign in as that user. The admin's personal account stays out of the setup.

**Reasons.**

- *Access is shared with the channel.* Any person in a channel where the connector is on can ask Claude to use it. Whatever the signed-in user can reach in Amplitude therefore becomes available to all members of those channels. An admin's own account would hand them the admin's reach.
- *Amplitude is the authority on permissions.* What the signed-in user may read or change is decided in Amplitude, and that user's roles and project access govern each request Claude sends through the connector. The `GET` method restriction belongs to the key pair of the separate API key route and places no limit on a sign-in.
- *The tools can write.* Amplitude's MCP tools create and edit charts, dashboards, and cohorts in addition to reading them.
- *Scope and traceability.* A dedicated user confines Claude to the projects that user has been added to, and it ties everything Claude does in Amplitude to a single account.

**Consequence.** For each Amplitude project, give the dedicated user the most limited role that still covers what the channels need, such as Viewer. Add the user only to the projects that those channels are meant to work with.